**If we tighten an agent's permissions at the authorization server, how soon does a live session notice? I assumed each call fetches a fresh token.**

Calls don't fetch a fresh token each time. With workload authorization grants (beta), self-hosted Claude Managed Agents servers obtain an OAuth access token for the agent and reuse a session's token until it nears expiry, for one hour at most. During that window, the session can miss changes that were made at the authorization server.

Revocation doesn't guarantee an immediate cutoff either: a token that has been issued can keep working until it expires, revoked or not.